Personalized sales outreach needs something specific to say about the person or company, and Common Room does not always supply it. A lookup may come back with no activity, no scores and no Spark research on the target. In that case, web search takes over as the place where Claude looks for personalization material. This instruction comes from compose-outreach, a skill in the Common Room plugin, which sits among the partner-built plugins of the anthropics/knowledge-work-plugins repository on GitHub.